**Manual cleanup after retiring a credential**

Deleting a secret by hand is sometimes the last step in retiring a credential on self-hosted Claude Managed Agents. It's needed when the server stores secrets in your own secret manager and couldn't delete one there. The API response won't reveal the problem, so the evidence is in the server's log: a failed removal entry with the credential's ID. Make that log check a habit after archiving or deleting any vault or credential.